**Reaching an upstream outside private address space from an MCP tunnel**

Out of the box, the proxy of a Claude Platform MCP tunnel (research preview) may connect only to upstream addresses in the RFC1918 private ranges. An upstream MCP server elsewhere can be permitted by listing its IPv4 address, or a CIDR range containing it, in `upstream.allowed_ips`. Dropping the address check altogether is the job of `upstream.disable_ip_validation`, which is `false` unless changed. An allow list and disabled validation cannot be combined in the same proxy configuration.